A passing **Test setup** in the Claude Console doesn't prove that a bucket built with your own tooling fully matches the CloudFormation template for Enterprise Frontier Safeguards (beta) customer-owned storage on Amazon S3. In the bucket policy, it examines only the two statements that refuse other setups' roles. For the KMS key, it confirms only that Anthropic can use the key through Amazon S3, and it doesn't check the key's policy or settings such as rotation. It skips the S3 Inventory configurations. Compare those parts with the template yourself.